From a shell, a project's attached files and documents can be listed through the Claude Compliance API with one curl command, where `$PROJECT_ID` holds the project ID and `$ANTHROPIC_COMPLIANCE_API_KEY` holds the key:

```bash
curl https://api.anthropic.com/v1/compliance/apps/projects/$PROJECT_ID/attachments \
    -H 'anthropic-version: 2026-10-21' \
    -H "Authorization: Bearer $ANTHROPIC_COMPLIANCE_API_KEY"
```

The command calls List project attachments and passes the key with `Authorization: Bearer`. The endpoint's listed headers are `anthropic-version`, shown here as `2026-10-21`, and the optional `x-api-key`, which this command does not send.